The chief financial officer of a medical supplies distributor wants to ask what would happen if one warehouse closed. She has never built a supply chain model and suspects that tools for this kind of question are meant only for specialists.

Optilogic's Claude Marketplace listing includes people in her position among its best-fit users: executives who want a straight answer to a "what if" question without needing modeling expertise. The same list names S&OP/IBP leaders (sales and operations planning, and integrated business planning), network design teams, transportation teams, supply chain modelers and analysts, and operational planners. By Optilogic's own description, then, the product is meant for specialists and for executives alike. She can add Optilogic to Claude from the marketplace page, and she needs a free or paid Optilogic account to use it.